"I can't login" is an option in the Claude Help Center for people who can't access their account. To reach it, click the message icon in the lower right corner of the Help Center, start a conversation, and select "I can't login." Anthropic can still help a locked-out user with three things: account deletion, data exports and subscription support.